"Sends data to another service" is a notice that someone reviewing the Claude for Manufacturing plugin will see on its claude.com marketplace page before installing it. The notice is attached to one of the included items, the Fusion connection. That connection comes with the plugin along with its skills, such as breakdown-diagnosis and data-consolidate.